# Worked example: three organizations, one billing account

An agency's Claude for Government tenant has three organizations: Research, Permits and Outreach. All three are linked to the same billing account, a funding pool with a dollar balance of credit. This arrangement is allowed because several organizations may share an account, although each organization is linked to exactly one.

**What lowers the balance.** Whenever any of the three uses Claude on a self-managed seat tier, the cost comes directly out of the shared balance. Usage on an Anthropic-managed seat tier leaves the balance untouched, since the seat price covers it.

**Research reaches its cap.** A tenant administrator has given Research a 7-day spend cap of $400, a limit on what that organization can spend from the account in the window. When Research hits $400, its usage is refused. Permits and Outreach carry on, because one organization hitting a cap does not affect the others on the account.

**The owner wants more room.** The Research owner opens the organization's Billing page and sees the $400 cap, but cannot change it. Spend caps are set by tenant administrators, so the owner has to ask one of them.

**The account runs out.** Later the shared balance is exhausted. This stop is wider than the first: usage on self-managed tiers ends in Research, Permits and Outreach alike, including any organization that was still under its own cap.